# Troubleshooting MCP App entry points in Claude

These entries apply to a remote connector with a tool marked as a global entry point, the mark that lets Claude list an MCP App on the **Artifacts** page.

**I added the entry point, reloaded, and nothing changed.**
Added or edited entry points can take up to about two hours to appear, reload or not. Select your connector at claude.ai/customize/connectors/yours, open the three-dot menu, and click **Refresh tools list**. Then open Artifacts in Claude on the web and check both the tiles and the **New** menu, since a listed app can be in either.

**I see the change, but a teammate doesn't.**
Refreshing updates the list for your account alone. Other people can still be waiting.

**Some of my apps have tiles and others don't.**
A connector can mark several tools, and Claude can list one app per marked tool. When many tools on one connector are marked, some apps may get no tile even though they meet every condition.

**The app is listed, but opening it fails.**
Inspect the tool's `name` for two underscores in a row, two dots in a row, or a dot next to an underscore. Claude lists such an app, yet launching it from the entry point can fail.

**The app opens inside the conversation, not full screen.**
On the web, full screen requires a view (one rendered instance of the UI) that supports `fullscreen`. Include `fullscreen` if you declare `availableDisplayModes`.

**An approval prompt appears before my app.**
Claude can ask for approval before the view opens. Whether it does can depend on the tool's permission, such as **Needs approval**, and on the conversation's permission setting.